A developer at a freight company looks after a set of stored notes for her Claude integration. She needs to delete one outdated entry, and she also wants to look through the saved versions in the same store.

The Claude API beta covers both jobs through its memory store endpoints. A memory store, identified by `memory_store_id`, holds individual memories. One memory is removed with a DELETE request:

```
DELETE /v1/memory_stores/{memory_store_id}/memories/{memory_id}
```

Memory versions have their own paths under the store:

```
GET  /v1/memory_stores/{memory_store_id}/memory_versions
GET  /v1/memory_stores/{memory_store_id}/memory_versions/{memory_version_id}
POST /v1/memory_stores/{memory_store_id}/memory_versions/{memory_version_id}/redact
```

The first is List Memory Versions, the second is Retrieve a Memory Version, and the third is Redact a Memory Version. Listing and retrieving use GET, while redaction is a POST to the version's path with `/redact` added. She deletes by `memory_id` and works with versions by `memory_version_id`.